"Era Online: Resurrecting a 1999 MMORPG with Claude Code" is a session of Code w/ Claude 2026. It tells how one person, working with Claude, brought back Era Online, a massively multiplayer online role-playing game (MMORPG) dating from 1999. The original game was written in Visual Basic 6, and the session's title names Claude Code as the tool used in the revival.